An inventory of Claude Developer API keys built from the Admin API's List API Keys endpoint can include keys that are gone for good. Those entries carry `status: "archived"`, so a report that counts only usable keys should filter them out. A key shows up this way after someone chooses **Delete** on the Claude Console's API keys page, an action that is permanent.